Some questions sent to a garden centre's chat assistant are trivial, such as opening hours, and others need a planting plan. Hannah, the engineer who runs it, would like the model itself to judge when thinking is needed and how much, and she needs to know which models allow that.

That mode is thinking with type 'adaptive', in which the model decides whether and how much to think. The Anthropic Terraform provider reports it through the `anthropic_models` data source. For each model, `items.capabilities.thinking.types.adaptive` says whether that type is accepted, and the answer sits in its read-only Boolean `supported`.

```hcl
data "anthropic_models" "all" {}

output "adaptive_models" {
  value = [
    for m in data.anthropic_models.all.items : m.id
    if m.capabilities.thinking.types.adaptive.supported
  ]
}
```

The output gives Hannah the IDs of the models that accept 'adaptive'. The provider is in public beta, so breaking changes may require updates to this configuration.